**Message threads: beta across the model list**

Message threads let a Messages API client create a short-lived conversation on Anthropic's servers and then send only the new messages on later turns. The feature is in beta, and that label applies to every model that supports it. Whether a request names `claude-opus-5-6`, `claude-sonnet-4-6` or `claude-haiku-4-5-20251001`, it uses the same beta feature. No supported Claude model offers message threads outside the beta, so choosing a different model does not change the feature's status.